Ingrid has spent a round tidying the agent that her publishing company's teams share. She needs to report back, and two items on her plan are still open because she chose to leave them alone. She wonders if that means the work is incomplete.

Step 5, Upkeep, of Anthropic's single-agent-loop-kit ends with a check-in on four things: what was deleted, what the audit from `/claude-api prompt-audit` proposed, the comparison for the round, and the ownership file. The kit also defines done. The plan is finished when every row is ticked or has a written reason for staying as it is. Ingrid does not have to change those two items, but each needs its reason written down before she can call the plan finished.